`throw new BetaToolError(...)`, placed inside a tool's body, sets the error text that Claude receives from the C# SDK's beta tool runner. The runner converts it into a `tool_result` with `is_error: true` and the content you supply. This is the way to control error content in C#, where the runner exposes no hook for inspecting a tool result before it's sent. The snippet is the `Run` property of a `BetaRunnableTool`.

```csharp
Run = async (toolUse, cancellationToken) =>
{
    try
    {
        return await CallExternalWeatherService(
            toolUse.Input["location"].GetString()!,
            cancellationToken
        );
    }
    catch (HttpRequestException ex)
    {
        throw new BetaToolError($"Weather service unavailable: {ex.Message}");
    }
},
```